Marc Provost, Chief Product Officer at Notability, has a longer-term vision of a fully agentic version of Notability Learn, the Claude-based study layer of the Notability app. He said, "We want to look at notes and previous quizzes to generate the most personalized next step, whether it's a visualization to better explain a specific concept, a burst quiz to go over weaknesses, a quick two-minute explainer to review something on the go."